# Briefing: leaving Zoom JWT authentication for Server-to-Server OAuth

**Status.** The authentication-flows guide in the partner-built Zoom plugin (rest-api skill, Anthropic's knowledge-work-plugins GitHub repository) marks Zoom's legacy JWT authentication as deprecated. Its instruction is to migrate to S2S OAuth, short for Server-to-Server OAuth.

**The replacement.** Server-to-Server OAuth is the flow that the guide recommends for backends. No user interaction is required, and the guide describes it as best for automation, scheduled tasks and backend services.

**What has to be created.** The app is built in the Zoom App Marketplace (marketplace.zoom.us) through Develop → Build App, with Server-to-Server OAuth selected as the type. Three credentials must be noted: Account ID, Client ID and Client Secret. The required scopes, which are the app's permissions, are then added; the guide's examples are `meeting:write:admin` and `user:read:admin`.

**How tokens are obtained.** The backend makes a POST request that uses all three credentials.

| Part of the request | Value |
|---|---|
| URL | `https://zoom.us/oauth/token` |
| `Authorization` header | `Basic` followed by base64-encoded `CLIENT_ID:CLIENT_SECRET` |
| `Content-Type` header | `application/x-www-form-urlencoded` |
| Body | `grant_type=account_credentials&account_id=ACCOUNT_ID` |

The Client ID and Client Secret are joined by a colon before encoding, while the Account ID is sent separately in the form body. The guide's Node.js example builds the encoded value as follows:

```javascript
const credentials = Buffer.from(
  `${this.clientId}:${this.clientSecret}`
).toString('base64');
```